The `build-mcp-server` skill, from Anthropic's `mcp-server-dev` plugin, ends its publishing phase with advice about plugins. It instructs Claude to recommend that the developer also ship a plugin that wraps the Model Context Protocol (MCP) server with skills, and notes that "most partners ship both". This is the fourth step of Phase 6, following submission to the Anthropic Directory, and it links to https://claude.com/docs/connectors/building/what-to-build.